**`external_user_details` in a Create User Profile response**

`external_user_details` holds what a platform states about the end customer it registers through the Claude API's Create User Profile endpoint. In the response, every field of the object is present, and any field the platform has not supplied is `null`. A request that sent no hashes gets this back:

```json
"external_user_details": {
  "account_status": "active",
  "country": "US",
  "email_hash": null,
  "entity_type": "business",
  "name_hash": null,
  "onboarded_at": "2024-11-02T08:15:00Z",
  "reference_id": "user_12345"
}
```

The whole object is absent under the legacy `user-profiles-2026-03-24` and `user-profiles-2026-08-18` beta headers.